**Total beginner here. I've got a company report and want to build RAG with Claude. Where do I even start?**

Begin by breaking the report into manageable pieces, called chunks. That is the first step of a retrieval-augmented generation (RAG) pipeline. A report with a medical research section and a software engineering section could, for example, become two chunks, one per section.

The second step is to run each chunk through an embedding model, which converts the text into a numerical embedding, meaning a list of numbers. Every chunk gets its own embedding. Those numbers are what you later store in a vector database and compare against a user's question, so that the best-matching chunk can be placed in the prompt you send to Claude.